**Claude Doc has no versions. Was it never published?**

*My downloader loops over `versions` for each Artifact. For Docs and Sheets the array is empty and `published_version_id` is null, so I've been skipping them as blank.*

Skipping them loses real content. For a Claude Doc or a Claude Sheet, the Claude Compliance API's `GET /v1/compliance/apps/code/artifacts` returns an empty `versions` array and a null `published_version_id` by design. Their versions hold only the web page that displays them, not the Doc's text or the Sheet's data.

When `artifact_type` is `claude_docs` or `claude_sheets`, download the text or data using the Artifact's `id`:

```
GET /v1/compliance/apps/code/artifacts/{artifact_id}/content?multi_file_format=zip
```

The Artifact-level `name` still holds the title for these, even with no versions listed.